**Running Ultracode without xhigh effort**

Before September 28, 2026, using Ultracode in Claude Code forced the effort level to xhigh. Version 2.1.284 separated the two, so Ultracode remained on whichever effort level was selected. In the VS Code extension, an on/off switch beneath the Effort slider controlled it, and the model pill showed "· Ultracode" at any level. The equivalent toggle lived in the `/effort` command, reached with the Tab key or typed out:

```
/effort ultracode on
/effort ultracode off
```